**Daytime refusals have tokens, overnight ones don't**

A film archive writes synopses with claude-fable-5-2. Staff requests during the day are sometimes refused with a retry token, while the overnight batch run never yields one, although the model is the same.

This matches the rules of fallback credit, a Claude Platform beta whose token in `stop_details.fallback_credit_token` is redeemed by a retry on a fallback model. A supported model isn't enough. The token is `null` when the request is part of a batch, which explains the overnight run.

Daytime calls can miss out too. No token appears if the request turns on `resumption` (resume on another model in that case), or if the refusal follows a tool call that didn't match your schema. The request must also have read tokens from the cache or produced output that another model can continue. Finally, some refusal categories add conditions that must be met.